**Why don't my company's gateway models show up in Claude Code's `/model` picker?**

There are two possible causes when Claude Code runs through an LLM gateway, the proxy your organization operates between Claude Code and the model provider. Either the gateway's model names aren't part of Claude Code's built-in list, or a `modelPicker` lineup is being shown in place of the built-in options.

For the first cause, enable gateway model discovery, which covers IDs that contain `claude` or `anthropic`, or add the names yourself with the model configuration variables. For the second, put the gateway models into the `modelPicker` lineup. If that lineup comes from managed settings, ask your administrator to add them.